**Built-in tools in Claude Desktop v6.6395.0**

Claude Desktop administrators shape Claude's built-in tools through managed configuration keys. Release v6.6395.0 (2026-11-17) changed how several existing keys affected those tools.

The keys `builtinToolPolicy` and `disabledBuiltinTools` refer to tools by name, and one name changed. `SetGoal` took the place of `ProposeGoal` in both. Configurations that still said `ProposeGoal` continued to be accepted.

`disabledBuiltinTools` also began to override another key. Code sessions have a WebFetch domain check, the subject of `skipWebFetchPreflight`. Where `WebFetch` appeared in `disabledBuiltinTools`, Code sessions skipped the check whatever `skipWebFetchPreflight` said. In that case the Firewall allowlist in Setup stopped listing `api.anthropic.com` as needed for the check.

Shell commands in Chat and Cowork received more time. With `mcpToolTimeoutSec` unset, a command used to stop after about 3 minutes. The new ceiling was 600 seconds, or the key's value if it was set and lower. A value of 120 therefore limited a command to 120 seconds, while a value of 900 left the limit at 600.

Finally, `allowedWorkspaceFolders` changed in two ways. In a local Code session, the Read tool could open a long tool result stored outside the listed folders, provided that its own session had saved it. For sessions over SSH to Linux and Mac hosts, file work in the session's starting folders went on while the app was away. An administrator who tightened the list during that time saw the change reach the running session only when the app was back.